The Problem Inversion Strategies workflow, part of the scientific-problem-selection skill in Anthropic's Bio-Research plugin, has four phases: identify the obstacle, select a strategy, apply the strategy, and evaluate alternatives. Phase 1 asks for a description of what is blocking the work and classifies the obstacle in two ways. Its type is technical, biological, competitive or interpretive, and its severity is run-of-the-mill, existential or end-stage.